**Q: Since Claude works with the OpenAI SDK, that counts as one of Anthropic's regular client SDKs, right?**

It doesn't. OpenAI SDK compatibility is official, and it does let you use Claude through the OpenAI SDK surface, but Anthropic places it among its libraries and integrations. Those are packages and compatibility layers that present Claude inside another framework's API surface rather than through the Messages API directly, and they are not general-purpose Messages API clients. So the compatibility layer fits when you want to reach Claude through the OpenAI SDK's interface. When you want a general-purpose client for the Claude Messages API, use one of Anthropic's client SDKs for Python, TypeScript, C#, Go, Java, PHP, Ruby, or Rust (beta).